# Worked example: reading a `key` call from the computer toolset

In the Claude Messages API, a key press by the computer toolset is represented by a `ComputerKeyToolUseBlock`. The block below asks for the Down key to be pressed five times; its `id` is illustrative.

```json
{
  "type": "tool_use",
  "id": "example_call_1",
  "caller": {"type": "direct"},
  "input": {"text": "Down", "repeat": 5},
  "name": "key",
  "toolset_name": "computer"
}
```

**Fixed fields.** `type` is `"tool_use"`, `name` is `"key"` and `toolset_name` is `"computer"`. The `id` must match `^[a-zA-Z0-9_-]+$`, which `example_call_1` does.

**Who made the call.** `caller` is a `ToolUseCaller`, the type that records whether the model invoked the tool directly or a server tool did so on the model's behalf. The value here is the direct form, `DirectCaller`. The alternatives are `ServerToolCaller`, for an invocation generated by a server-side tool, and `ServerToolCaller20260120`.

**What to press.** `input` is a `ComputerKeyInput`. Its `text` string holds the key or key combination, and its optional `repeat` gives the number of presses. Five is valid because the allowed range is 1 to 100; leaving `repeat` out would mean the default, 1.

**Changing the key.** Case does not matter in key names, so "down" would name the same key as "Down". Other supported common names include "Up", "Left", "Right", "Home", "End", "Page_Up", "Page_Down", "Return", "Tab", "Escape", "Delete" and "BackSpace". To add modifiers, join them to the key with "+", as in "ctrl+s", "alt+Tab" or "ctrl+shift+Escape".